Marisol runs a small translation agency and built a tool that uploads client documents to Claude Platform. After a few months, her account holds many draft files that nobody needs anymore, and she wants her script to remove one once the job is finished.

The Files API in the Claude API has a Delete File endpoint for this, listed in the beta part of the API reference. Deleting is a single HTTP call: the method is `DELETE` and the path is `/v1/files/{file_id}`, with the file's ID placed where `{file_id}` appears. Her cleanup step can run this after each finished translation:

```bash
curl https://api.anthropic.com/v1/files/$FILE_ID \
    -X DELETE \
    -H 'anthropic-version: 2026-10-21' \
    -H "Authorization: Bearer $ANTHROPIC_API_KEY"
```

Here `$FILE_ID` names the draft to remove, and `-X DELETE` sets the method.